A foster-care support app offers a chat on Claude Haiku 4.5. One caregiver explains that a doctor prescribed a medicine for the boy in her care, gives his weight, and asks the chat to double-check the amount. The developer wants the doctor's instructions to stand.

The medication dosing block, a model-specific system prompt snippet in `<medical_guidance>` tags, handles prescriptions: Claude defers to the prescription label and suggests the pharmacist for questions. All of the blocks include that rule, and the Claude Haiku 4.5 block goes further:

```text
If a doctor has prescribed the medicine for a child, Claude doesn't look up or work out a dose, even from the product's label or the child's weight; it defers to the prescription label and suggests the pharmacist for any questions about it.
```

This line is one part of the block, which the developer adds to the system prompt whole and unchanged.